**Q: The messages in the Claude Code communications kit look finished. I can paste them into Slack and hit send, right?**

Not as they stand. Everything in the kit is draft copy, and each message needs three edits before it goes out. First, rewrite it in your organization's own voice. Second, swap the example tasks for real bugs and modules from your own codebase. Third, replace every placeholder in square brackets, such as `[Owner name]`, `[module]` or `[file]`.

For instance, the suggested prompt "The test in [file] is flaky — figure out why and fix it" should name a test file that your engineers recognize. The reason for this work is adoption: the announcements that actually drive it are the ones that read like someone at your company wrote them.